**I run a small brand and I'd love to know who's already posting about my corner of the market. Where does Hermoso's plugin look, and what do I get back?**

The part you want is `find-creators`, a skill in the Hermoso Creators & Affiliates plugin on the Claude marketplace. It finds creators for a brand by searching three places for a niche: organic TikTok, Instagram Reels and YouTube. What comes back is a list of the creators who post about that niche, in alphabetical order. Beside each creator are their public counts, and the number of posts found is one of them.